# Questions and Answers: Errors When Server-Side Fallback Meets a Schema

Server-side fallback is a Claude API beta (header `server-side-fallback-2026-07-01`) that retries a refused request on a model selected by `fallbacks`. These questions concern requests with a schema, that is, with structured outputs or strict tool use.

**Why does my request return 400 after I listed a newer model?**
If the requested model is Claude 5.5 or earlier and `fallbacks` lists a model later than Claude 5.5, the API returns a 400 error when the request has a strict server tool. Code execution is the one exception.

**I set `fallbacks: "default"` with a Claude 5.5 or earlier model. Why did the refusal stand?**
For such a request with a schema, default routing skips models later than Claude 5.5. Naming a later model in `fallbacks` is the only way to fall back to it.

**Where did `schema_enforcement_failed` come from?**
An attempt on a listed model later than Claude 5.5 obeys that model's rules, not those of the requested model. In rare cases it stops with `schema_enforcement_failed`.

**Why does my refusal lack a fallback credit token?**
A refusal can carry a fallback credit token for a retry that you send yourself. When the requested or a fallback model is later than Claude 5.5 and the refusal follows a tool call that didn't match your schema, no token is included.

**Redeeming the token returned 400. Should I retry?**
Under the same model condition, this can happen when the mismatched output was JSON output. The right move depends on server tools. With no server tool run, resend the request and omit the token. Once a server tool has run, return the error to your caller, because a retry executes the tool again and bills it again.